**Every `trigger` example I've seen for Claude context editing says `input_tokens`. Is that the only unit it takes?**

There are two. For tool result clearing (`clear_tool_uses_20250919`), part of the Claude API's context editing beta (header `context-management-2025-06-27`), the `trigger` threshold can be given in `input_tokens` or in `tool_uses`. With `input_tokens`, the size of the prompt activates clearing, as in `{"type": "input_tokens", "value": 30000}`. With `tool_uses`, the number of tool uses activates it instead. In both cases clearing starts once the threshold is exceeded. Leaving `trigger` out gives you the default, which is token based: 100,000 input tokens. The unit you choose only affects when clearing begins, and the separate `keep` option still sets how many recent tool use/result pairs stay.